An operations engineer adds dedicated cloud accounts for two teams by appending them to the end of the gateway config. A week later the shared account is still serving both teams, and the new accounts sit nearly idle.

The cause is ordering. The Claude apps gateway tries the upstreams (inference destinations) in `gateway.yaml` in listed order. An upstream with a `groups` list admits only developers in those identity provider groups, while one without `groups` serves everyone. Placed early, the open upstream takes a team's requests ahead of that team's own upstream. Moving it to the bottom fixes the routing:

```yaml
upstreams:
  - name: bedrock-search
    provider: bedrock
    region: us-east-1
    auth: {}
    assume_role:
      role_arn: arn:aws:iam::222222222222:role/claude-gateway-bedrock
    groups: [search-eng]
  - name: bedrock-shared
    provider: bedrock
    region: us-east-1
    auth: {}
```

Now `search-eng` developers start at `bedrock-search` and reach `bedrock-shared` on failover. Every gateway replica needs Claude Code v2.1.314 or later for `groups`.